The developers of a recipe-sharing app have three jobs for an agent: explain how the search ranking code works, fix a bug in a way that a teammate can inspect before merging, and summarize a folder of survey spreadsheets stored on a shared drive.

On self-hosted Claude Managed Agents, the first two jobs call for a Git repository attached to the session. Git repositories are the right choice when an agent should review code or answer questions about it, and when its changes should land on a branch that the team can review. The session starts with the repository cloned in its sandbox, and the prompt tells the agent which branch to push to.

The spreadsheets are a different case. They aren't in a repository, so the team moves that data in and out of the session instead.